The only developer at a language school is building an AI agent for the office staff. The school takes its course fees through Mollie, and he wants the agent to work with those payments, the recurring tuition plans and the school's account information. His question is whether something already exists that presents all of this to an agent as tools.

The Mollie MCP server, offered through the Mollie plugin in the Claude marketplace on claude.com, is described for this job. According to its listing, the server turns the Mollie API into a toolkit that AI agents can use to handle payments, subscriptions and account data. The toolkit consists of named tools, such as `CreatePayment`, `CreateSubscription` and `GetOrganizationDetails`. He can find it at `https://claude.com/marketplace/plugins/mollie`, where an "Add to Claude" link opens in a new tab.